**Q: Which container registries can I pull from in a Claude Code cloud environment on default network settings?**

With **Limited** network access and the **Allow package managers** checkbox checked, which is how a new cloud environment is set up, sessions can reach several registries on the default allowlist. Docker hosts include registry-1.docker.io, auth.docker.io, hub.docker.com and download.docker.com. Beyond Docker, the list has gcr.io together with the wildcard `*.gcr.io`, ghcr.io, mcr.microsoft.com and public.ecr.aws. A setup script that pulls an image from ghcr.io, for example, is contacting an allowed host. If the unified HIPAA configuration is applied to your organization, its own network access rules tell you which domains sessions can reach.